**Q: I'm new to User Profiles in the Claude API. My understanding is that the details we give about a customer are just our own statement and Anthropic doesn't check them. Is that correct?**

Yes. A user profile represents an end customer that your platform serves, and its `UserProfileExternalUserDetails` object holds details about that entity as the platform states them. Anthropic does not verify them.

When you read the object, expect every field to be present. A field that your platform has not filled in is `null`, and it stays `null` until the platform supplies a value. To find out whether a detail has been provided, test the field for `null`, because checking whether the key exists will always succeed.